**Why an archived service account is missing from the list**

A service account that has been archived does not appear in a default listing of an organization's service accounts from the Claude API. To have archived accounts returned along with the others, add `include_archived=true` to the query string. This boolean parameter is optional, defaults to false, and belongs to the beta List Service Accounts endpoint.

```
GET /v1/organizations/service_accounts?include_archived=true
```